`cache_missed_input_tokens` is a number inside `diagnostics.cache_miss_reason` in a Claude Messages API response. It gives the approximate count of input tokens that would have been read from the prompt cache had the prefix matched the previous request. The field appears on four reason types: `model_changed`, `system_changed`, `tools_changed` and `messages_changed`. Reasons of type `previous_message_not_found` and `unavailable` don't have it.

```json
{
  "diagnostics": {
    "cache_miss_reason": {
      "type": "system_changed",
      "cache_missed_input_tokens": 4200
    }
  }
}
```